Diverted requests are what a stolen connect token makes possible against a Claude Enterprise MCP tunnel. The connect token authenticates a tunnel client's outbound connection, so a person holding it can draw your requests to their own tunnel client, and those requests can fail. With that token alone the person can't read the requests, because the TLS session from Anthropic to your proxy prevents it.